# Anatomy of a `claude agents --json` entry

In Claude Code, `claude agents --json` prints sessions as a JSON array and then exits. Two groups appear by default: sessions whose process is running, and background sessions that have no process but are in the `working` or `blocked` state. Sharing `~/.claude` across machines or containers can leave a running session out. Each entry describes one session, and its fields fall into layers.

**Always present.** `cwd` is the working directory, `kind` is `interactive` or `background`, and `startedAt` is the start time in Unix milliseconds.

**Background sessions.** `id` is the short ID that `claude attach`, `claude logs` and `claude stop` accept. `state` is one of `working`, `blocked`, `done`, `failed` or `stopped`.

**While the process is alive.** `pid` gives the process ID, and `status` is `busy`, `waiting` or `idle`.

**When `status` is `waiting`.** `waitingFor` names the obstacle:

| Value | Meaning |
| :- | :- |
| `permission prompt` | An approval |
| `input needed` | A question from Claude, or an MCP server's input request |
| `sandbox request`, `worker request`, `dialog open` | The other kinds of wait |

**When set.** `sessionId` is the full session UUID, which works with `claude --resume`. `name` is the session's name; an interactive session you haven't named carries one that Claude Code assigns.

`state` and `status` answer different questions. A `state` of `working` covers a running turn and also the gaps between steps of work the session drives on its own, such as a `/loop` iteration or a wait on CI. To learn whether the process is doing something at this moment, check whether `status` is `busy`. Among the end states, `failed` means the task ended with an error and `stopped` means the session was stopped.

Agent view, the screen that `claude agents` opens, is in research preview.